The single agent loop kit, Anthropic's GitHub repository anthropics/single-agent-loop-kit, is the companion to an article on claude.com titled "Building agents: When to fold subagents into your main agent loop." The kit is a starter for moving a system built from a router or orchestrator and specialist subagents toward one agent loop. The article's address is https://claude.com/resources/articles/building-agents-when-to-fold-subagents-into-your-main-agent-loop.